**Signed out of connectors and asked for permission again**

Nadia, a backend developer, got her history back after her company changed its Claude Desktop third-party (3P) configuration. Her connectors now want a sign-in, tools prompt her again, and a log file she attached to a Code session is missing.

This is expected from the automatic copy of earlier third-party sessions. It leaves out connector sign-ins, files attached to Code sessions, and **Always allow** choices. App preferences stay behind as well, such as the model, per-tool permissions, and notifications. Nadia sets these up again as she needs them.

Some tool settings do carry over in Claude Desktop 20.12914.0 or later. Tools and connectors that she turned off remain off, and tools that she set to ask keep that setting. The exception is a connector that has another name in her organization's configuration.